**Which credential does a webhook-woken worker use?**

*Python, self-hosted sandbox on Claude Managed Agents, woken by webhook. I assumed the worker's client takes my regular API key. Right?*

In this pattern the client authenticates with the environment key, a credential (`sk-ant-oat01-...`) that you generate in the Console on the page of your self-hosted environment. Store it as `ANTHROPIC_ENVIRONMENT_KEY`, store the environment's `env_...` ID as `ANTHROPIC_ENVIRONMENT_ID`, and pass the key through `auth_token`:

```python
import os
import anthropic

environment_key = os.environ["ANTHROPIC_ENVIRONMENT_KEY"]
environment_id = os.environ["ANTHROPIC_ENVIRONMENT_ID"]
client = anthropic.AsyncAnthropic(auth_token=environment_key)
```

Keep both variables in scope. The work poller (`client.beta.environments.work.poller`), which claims items from the queue, and `handle_item()`, which services each claimed item, both take `environment_id` and `environment_key` as arguments too.